For a design review, an engineer on a restaurant-reservations platform labels every dependency by maturity and by the agreement that covers it. One row is still blank: the Claude Platform option that lets the company stop Anthropic's staff from reviewing what automated safety monitoring finds in its traffic.

That option belongs to Enterprise Data Controls, which allows an organization to turn off Anthropic Human Review on Anthropic-managed storage. The maturity column should read "beta", because Enterprise Data Controls is in beta on Claude Platform. The agreement column should point to the organization's agreement with Anthropic, such as the Internal use only terms, the Commercial Terms of Service (anthropic.com/legal/commercial-terms), and the Service Specific Terms (anthropic.com/legal/service-specific-terms). Eligible enterprise organizations get access by accepting the terms from the Programs page in the Claude Console.